Gains on the cases a developer read while tuning a Claude-powered app describe the process of iterating, so they cannot serve as the result. What counts after hill-climbing on an eval (repeatedly changing the app and re-running a fixed eval) is how far the held-out test score moved from the starting version to the winning one. Both scores carry confidence intervals, and the difference is stated beside them. This baseline-to-winner test delta is what the `/claude-api hillclimb` report calls its headline.